**Resumable Messages: one assistant turn across several requests**

A developer who asks Claude for a 20,000-word guide can hit the length limit of a response halfway through a sentence. Asking again would produce a new guide, when the developer wants the remainder of the first one. Resumable Messages, a feature of the Claude API, addresses this case. It allows a single assistant turn to stretch over multiple requests: the response pauses, the API hands back a resumption token, and a later request that carries the token lets Claude carry on with the same work.

Three stopping conditions can lead to a pause with a token. The response can reach `max_tokens`, it can reach the server timeout, or it can stop with `pause_turn`. In each case the API can pause the turn and return a token, but a token is not guaranteed. The feature is meant for long responses, and a short one might come back without a token.

Those triggers line up with the situations the feature is for. It fits a turn that needs more output than a single request allows, a turn that needs more time than a single request allows, and long responses that break off partway through a sentence or a tool call.

Resumable Messages is in beta. Requests opt in with the header `anthropic-beta: resumption-2026-10-08`. As a beta feature, it is provided under the customer's agreement with Anthropic, for example the Commercial Terms of Service, and under the Beta Services section of the Service Specific Terms.